**How often does the MCP auth call happen, how long is it, and could it ever just not take place?**

The Auth IG Call, run by the Model Context Protocol (MCP) Authorization Interest Group, has a fixed slot every 2 weeks and lasts 45 minutes. Each meeting is built from its agenda. Typical slots are a problem pitch, a progress update on a SEP or an ext-auth (authorization extension) draft, a demo of a prototype or reference implementation, or a deployment or interoperability report from implementers of a shipped extension.

Yes, a given call can be skipped. When the agenda is thin, the call is cancelled in that call's agenda thread in the `#auth-ig` Discord channel, and the slot is kept for next time. Check the thread before you dial in.